A DevOps engineer hosts her company's plugin catalog behind a server that expects two custom HTTP headers on each request. A single token doesn't satisfy it, so she has been running a small relay that adds them for the company's third-party (3P) Claude Desktop deployment.

The relay can go. Claude Desktop v2.9939.2 (2026-09-24) changed `allowedPluginMarketplaces` so that a `url` marketplace's `credentialHelper`, the helper that prints its credentials, can print a JSON object of HTTP headers. It is the same form that a managed MCP server's `headersHelper` prints. She changes her helper to output a JSON object containing both headers, and Claude Desktop sends them on every request to that marketplace. The existing token and credential-line forms remain available, so helpers for her other marketplaces need no change.